**Adaptive and extended thinking: placement in a tool loop**

Adaptive thinking in the Claude API places reasoning according to need. It appears before the first tool call when the request calls for it, and after a tool result when the result calls for it. That behavior applies on every model that has adaptive thinking. Extended thinking, which is deprecated, follows a different pattern: thinking always comes before the first call, and it appears after a tool result only with a beta.